When a design feature is essential to use, or when it affects cost or quality, that feature is a problem for a design mark or for trade dress regardless of what others have registered. A design mark whose feature performs a function therefore draws a flag before any database search is run. Anthropic's ip-legal plugin, in the claude-for-legal repository, lists this test under the name "Functional" in the knockout table of its `/clearance` trademark skill.